**Q: How do I stop Claude for PowerPoint from guessing what I want on a new slide?**

End your request by telling Claude to ask questions as needed. That instruction makes Claude for PowerPoint think before it builds. It holds off on generating the slide, reads the content already in the deck, considers what is missing, and asks you clarifying questions first. In a fintech deck that needs a slide on AI, for instance, it may ask which AI-native players to feature, or how technical the slide should be relative to the rest of the presentation. After you reply, Claude generates the slide with your answers already factored in.